**`listen.public_url` (Claude apps gateway)**

`public_url`, in the `listen` block of `gateway.yaml`, is the externally visible `https://` origin of the Claude apps gateway. The gateway uses it to build the identity provider (IdP) `redirect_uri` and discovery metadata. It is required unless `host` is a loopback address, and boot fails without it otherwise, because the gateway doesn't derive its own origin from client-spoofable `X-Forwarded-*` headers. Enabling telemetry requires it as well.

```yaml
listen:
  public_url: https://gateway.example.com
```